**ITU-R BT.601 formula in the Zoom plugin's guide**

ITU-R BT.601 is the formula that the Linux Video SDK guide of the partner-built Zoom plugin (Anthropic's knowledge-work-plugins repository) uses to turn YUV values into RGB. It subtracts 16 from Y and 128 from each of U and V, combines the offsets with integer coefficients, shifts right by 8 bits, and finally clamps R, G and B to the range 0–255.

```cpp
int C = Y - 16;
int D = U - 128;
int E = V - 128;

int R = (298 * C + 409 * E + 128) >> 8;
int G = (298 * C - 100 * D - 208 * E + 128) >> 8;
int B = (298 * C + 516 * D + 128) >> 8;
```